# Worked example: linking a Google Cloud project past a sharing policy

Priya, an admin, is linking a Google Cloud project to her organization in the Claude Platform Verification Portal. She runs the setup command that the portal shows, and Google Cloud rejects it with an error that contains “do not belong to a permitted customer”.

**Reading the error.** The cause is a domain-restricted sharing policy, which permits IAM grants only to members of the organization. The same problem can also appear with the words “not in permitted organization”.

**Getting the exception.** The command names Anthropic’s verifier service account. Priya sends that name to her Google Cloud organization admins and asks them to let this project grant it a role. They reply that their policy can allow only entire organizations. In that case an ID is needed for the policy, so she asks her Anthropic account team which ID to allow and passes it on.

**Running the command again.** A change to this policy can take as long as 15 minutes to apply. Priya lets that time pass, reruns the command, and it succeeds.

**Verifying.** The portal’s first answer is “Couldn’t verify access”. The cloud can take a minute to apply the setup, so she waits that long and clicks **Try again**, which works. Had it failed, her next move would have been the likely causes listed under the message, with **Back to instructions** available to review the setup.

**Afterward.** The status reads **In progress**. The project is linked, and Anthropic is still sharing existing user profiles with it, so she waits. A status of **Taking longer than expected** would mean that the sharing had stalled on a linked account, and if it stayed, she would contact the account team or Anthropic support.